Imagine a cloud session in Claude Managed Agents mounting two GitHub repositories that each contain `.claude/skills/code-review/`. Neither copy is dropped: the agent is told about both, and their separate paths distinguish them. The outcome is identical if the clash is between a repository's skill and one attached to the agent definition. Repository skills are designed to sit alongside those attached through the agent's `skills` array.